A subtitle-localization service keeps a list of in-flight jobs and needs to know which agent failures wipe them out. It runs on Claude Managed Agents (beta, header `managed-agents-2026-04-01`) with async tools, where the agent uses tools through scripts that make calls. Most stops, the events that halt a turn, leave scripts open. Errors such as these three are not stops, and the server ends the thread's scripts and closes their calls:

- A `session.error` event that ends the turn because of an Anthropic safety check.
- An `exhausted` error (a `session.error` whose `retry_status` has type `exhausted`) because the thread isn't allowed to run or to use its model.
- On a subagent's thread, an `exhausted` error because the Messages API can't accept an image, document, URL, or file.

The service drops a job when its call gets a result with `is_error` set to `true`. The three cases are examples, not a complete list.